**Kotlin habit, Java project:** I'd normally write a `when` over the type. What cases can a `JsonValue` from the Anthropic Java SDK be split into?

Use a `JsonValue.Visitor`, an object with methods for the different JSON types, and hand it to `accept(...)` on the value. Its methods include `visitNull()`, `visitBoolean(boolean value)`, `visitNumber(Number value)`, `visitString`, `visitArray`, `visitObject` and `visitMissing`.

```java
String description = jsonValue.accept(new JsonValue.Visitor<>() {
    @Override
    public String visitBoolean(boolean value) {
        return "flag: " + value;
    }

    @Override
    public String visitNumber(Number value) {
        return "count: " + value;
    }

    @Override
    public String visitNull() {
        return "null";
    }
});
```

Any method you leave out delegates to `visitDefault`, which throws unless you override it, so this example fails on a string.